**Q: Is there a Claude plugin that can help me with official paperwork? I have a passport application and a couple of other forms to get through.**

A: Basic Docs is a plugin on the Claude marketplace made for filling out government forms with Claude. Its listing names the U.S. passport application, which is form DS-11, along with the W-9, the I-9, and USCIS forms such as the I-130 and the N-400. Claude finds the form, explains each box and fills it with what you say in the chat. You then get a link to check, sign and download the PDF. The listing states that Basic Docs is not legal advice and that it hands nothing in.